# Shopping agent and merchant agent: how the scaffold rules differ

`/scaffold-commerce-agent`, from the commerce-builder plugin in anthropics/commerce-agents, can generate a shopping agent, which serves a customer, or a merchant agent, which serves an operator and stages each write as a change for the host application to apply.

| Topic | Shopping agent | Merchant agent |
|---|---|---|
| Executor (runs tool calls) | `ShoppingToolExecutor` | `MerchantToolExecutor` |
| Exception it maps | `NotOffered`, in `shopping_agent/backend.py` | `ChangeNotApplicable`, in `merchant_agent/changes.py` |
| Domain tailoring | `domain_rules`, one prompt bullet per conduct rule | extended guardrail tuples |
| Approval settings | not named in these rules | `require_host_approval`, `approval_surface` |

`NotOffered` applies when the system is on but the store does not serve one item or seller. For worked uses of `domain_rules`, the repo's travel, telecom, and entertainment examples set them.

The merchant's guardrail tuples are `protected_fields`, `price_bearing_fields`, and `listing_update_blocked_fields`. They are meant to be extended, with one caution: assigning a tuple replaces the defaults.

Approval is split between two places. The project's decision record, a section the command writes into `CLAUDE.md`, states who enforces it. When host approval is in use, host code sets the approval mark, as `change_action` does. The platform write is performed by the backend's `apply_change` whether or not host approval is used.

Several rules hold for both roles. A port or executor subclass maps its own exceptions in `domain_error` and is supplied as `executor_class=` to the agent, the SDK toolset, or `build_server`. Fencing and provenance arrive with the imported executor and runtime and remain on. Skills are copied without edits, and the prompt, tools, and index are built once per process. No payment or order-placement code is generated; `checkout` renders the cart for the host's own flow.